**Q: Feeding a list token into the messages call?**

Took `next_page` from the local session list. Passed it as `page` to local session messages. Got a 400. Both are Claude Compliance API session endpoints, so why?

**A:** A token works only where it was issued. The local session list and the local session messages endpoint both return a 400 `invalid_request_error` for a `page` value they cannot decode:

```text
The page parameter is not a valid cursor for this request.
```

A token from a different endpoint is one such value. The others to check are a token issued under a different parent organization and one that was truncated or altered after you stored it. Keep a separate cursor per endpoint, and resend each `next_page` unmodified to the endpoint and session it came from.